**Q: I've sat through plenty of calibration meetings. When Anthropic's `performance-review` skill preps one, which ratings does it suggest flagging, and how are promotions and pay changes written up?**

A: The skill belongs to the human-resources plugin in anthropics/knowledge-work-plugins. Its calibration template has a Calibration Discussion Points list, where each employee appears with the reason their rating may need discussion. The examples given are a borderline case, a first review at level or a recent role change.

Promotion Candidates is a table of employee, current level, proposed level and justification, and the justification is evidence of next-level performance. Compensation Actions pairs each employee with an action and a reason. The actions listed are promotion, equity refresh, market adjustment or retention.